**Forum answer: "`ant` fails auth on my laptop but gives a different error on my desktop"**

> Both machines export `ANTHROPIC_PROFILE=team`. The desktop has a new `ant`, the laptop an old one. It all worked in spring.

Two separate problems fit this, and `ant auth status` helps tell them apart. Run it on each machine: it reports the credential source that `ant`, the Claude API's CLI, chose and the active workspace. `ant profile list` shows whether `team` is still there.

**If the `team` profile exists,** its login has probably aged out. A profile stored by `ant auth login` holds a refresh token with a hard expiry, and regular use doesn't postpone it. Before any other debugging, run:

```sh
ant auth login --profile team
```

(If your code uses the Ruby gem, read that SDK's own guidance first.)

**If `team` was deleted or renamed,** the version gap explains the differing symptoms.

- From `ant` 2.17.0, naming a nonexistent profile in `ANTHROPIC_PROFILE` is an error, except when `ANTHROPIC_API_KEY` or `ANTHROPIC_AUTH_TOKEN` is set.
- Earlier versions skip the missing profile and print no note. They don't try your active profile either. With no key, token, federation variables or platform settings available, the request leaves with no credential attached.

Application code that inherits the variable is affected too. Current Anthropic SDKs raise an error for a missing profile instead of trying the next credential source. The exceptions are the TypeScript and PHP SDKs before 1.0, which skip it.

The login command above repairs this case as well, since it creates `team` when the profile is absent. If the profile was renamed, correct the variable instead.